An in-house legal manager has a new AI tool connected and ready, but nobody on his team can say which tasks to try it on. Anthropic's guide "Claude for the legal industry" treats this as the cold start problem, and its adoption roadmap recommends using Claude itself to solve it. The step comes in the foundation phase, after access and connectors are in place. The manager points Claude at the team's inbox, its ticket queues and other work, and has it analyze the legal ticket requests found there. The aim is to figure out what Claude might be able to assist the department with, working from the requests the team already receives.